**Q: Self-employment tax math in tax-season-organizer: which base, which rates?**

A: The base is annualized net profit, meaning the full-year estimate projected from year-to-date profit, rather than the year-to-date figure itself. The tax-season-organizer skill in Anthropic's Small Business plugin multiplies that amount by 92.35% and then by 15.3% to get self-employment (SE) tax. It also shows the deductible half of the SE tax. As a hypothetical illustration, annualized net profit of USD 100,000 times 92.35% is USD 92,350, and that times 15.3% is USD 14,129.55. The calculation is the third section of the skill's quarterly estimated tax summary, which is prepared for an accountant's review and is not tax advice.